A mismatch between the drawing revision in a plant's library and the one in its ERP system halts supplier sourcing entirely in Anthropic's Claude for Manufacturing plugin, and a part with just one qualified supplier draws a loud warning. To spare buyers from normalizing several bid formats, the outgoing package requires suppliers to give unit price per quantity, separate tooling cost and a split lead time. Anything missing from a complete package is named. Phrases like "source this part" or "get quotes on this" call up the skill that does this, `supplier-quote-request`.